Every month, the manager of a proteomics core facility repeats the same literature searches and merges the results by hand. He also wants a defined path from mass spectrometry data to pathway maps.

Using the ToolUniverse desktop extension in the Claude Desktop App, he can ask Claude for a reusable workflow returned as a composed tool, and for a proteomics design that uses UniProt, PRIDE and KEGG tools:

```
Build a reusable workflow that runs multiple literature searches in parallel, consolidates results, and produces a reproducible report. Return the workflow as a composed tool with clear inputs and outputs. Using ToolUniverse's UniProt, PRIDE, and KEGG pathway tools, design a complete proteomics workflow: from protein identification using mass spectrometry data to functional analysis and pathway mapping.
```

The proteomics workflow covers data processing and quality control, function annotation, pathway analysis, statistics, interactive visualizations and summary reports.